**Anthropic's directory: three checkpoints before a plugin is listed**

Anthropic's directory lists a plugin after it has been checked at three points:

1. The `claude plugin validate` command in Claude Code, which looks for syntax and schema errors locally.
2. The **Validate** button in the developer portal at claude.ai/directory/manage, which runs every validation check, including the README, license, and name checks.
3. A scan after you submit, which checks the plugin's files again and runs a security scan.

The portal checks more than the command does.